**Q: Which Claude models give me a million tokens of context?**

Claude Sonnet 4.6 and Claude Opus 4.6 both provide a 1M-token context window, according to the Claude Cookbook notebook on context engineering published March 20, 2026. The context window is the total input the model can take on one request: user messages, the model's own reasoning and tool results together.

The notebook's research agent used that room to read a full corpus of eight documents with no context management, peaking at 335,279 tokens. A large window does not remove the need to manage context, though. The notebook also describes context rot: as the number of tokens in the window increases, the model's ability to accurately recall information from that context decreases, even before the hard limit is reached.